A lawyer who needs a status request drafted for just one matter does not have to wait for the weekly Monday run of the litigation-legal plugin in Anthropic's claude-for-legal repository. Passing the matter's slug, its identifier, produces the outside-counsel draft for that matter alone:

```
/litigation-legal:oc-status --slug=[slug]
```

For an unscheduled run that uses the default filter instead, the command is entered without a flag, as `/litigation-legal:oc-status`. Either form is available whenever it is wanted.